"Did we get billed twice?" asked the controller of a dental-equipment distributor. His slide showed one Claude Enterprise figure for November 2026, copied from a report saved in early December, and a colleague's fresh query showed a larger one.

Nobody was charged again. On December 22, 2026, Claude Enterprise cost and usage reports, served by the Usage and Cost Analytics API and the Claude Enterprise Analytics API, started showing some costs during the month instead of after it closes. As a consequence, totals for November and December 2026 could be higher than in reports saved earlier, even though those costs were not new charges.

The developer who maintains the distributor's reporting table had a clear fix: request November and December 2026 again, then replace the saved rows for both months with the new results. Refreshing November alone would leave December's rows out of date.